**Q: Can we use Claude inside Slack? What's it called?**

Yes, the product is Claude Tag, and it runs in your Slack workspace. To use it, tag Claude in any thread, and you get help right in your channels and threads. The connection also works in the other direction, letting you bring Slack context into your conversations with Claude. Claude Tag is best suited to team collaboration, preparing for meetings and getting quick answers in the context of whatever your team is discussing.